A workflow printout in Claude Managed Agents (beta) is produced when an agent is asked to show the dynamic workflow, its written plan, that started a run. The agent writes the text again from its own context, which makes the result a copy and not a stored record. Anyone receiving it should be told so. To verify it, match its phase names against the `workflow_run.created` event of that same run. The event cuts names to 64 characters, so a longer printed name can agree only on its first 64.